**A good reply, then "not found"**

A ski resort's trip assistant opens a replacement message thread after threshold compaction (Claude API, beta headers `message-threads-2026-08-12` and `compact-2026-01-12`). The reply looks fine, but the following continue request returns a 404 error, because the API served the request without storing it.

This might happen when the `compaction` block isn't in an `assistant` message with no messages before it, or when the request ends with an `assistant` message containing anything besides the block. It does happen, unannounced in the response, when a create request keeps the messages before a block that has a summary.

Begin the create request's messages like this, and keep sending the `compact_20260112` edit:

```json
"messages": [
  {
    "role": "assistant",
    "content": [{ "type": "compaction", "content": "Summary of the conversation: ..." }]
  }
]
```

Any recent turns go afterward, ending with a `user` message.